**Worked Example: A Repair Ticket Closed Late**

Suppose a plant uses Anthropic's Claude for Manufacturing plugin and its CMMS (maintenance system) has no live connector. IT has scheduled the maintenance export that the plugin's `onboarding` skill specifies, and the `breakdown-diagnosis`, `daily-production-report` and `data-consolidate` skills read it instead of a connector.

A mill breaks down and a technician opens a repair ticket. The next export carries the six always-required fields. `work_order_id` holds the CMMS's ID without alteration, and `asset_id` matches the downtime export from the MES (manufacturing execution system). Had the two systems used different IDs, both columns would appear. `asset_name` gives the plant's name for the mill, `type` is `corrective` (the other values are `preventive` and `inspection`, and blank is not allowed), `status` is `open`, and `opened_at` records the start.

Three weeks later the ticket is closed. Each export spans a rolling 90 days of `opened_at`, so the following file picks up the late closure, as it would a reopened ticket. The record is re-exported in full, and the newest file wins on `work_order_id`. The row now shows `closed` and may include the optional fields `failure_mode`, `parts_used` (`part_no:qty;…`), decimal `labor_hours`, and `close_out_note`, the verbatim free text that `breakdown-diagnosis` mines. The remaining optional field, `pm_plan_id`, is meant for preventive work.

Suppose this plant also calls its production jobs "work orders." Group 5 of the onboarding interview, which captures the plant's words for the six join keys and its organizational units, warns that this term always collides, because maintenance systems use it for repair tickets too. The skill tells Claude to record both the plant's word and the build term. The plant's words are the ones displayed.